**How to move a Claude Code self-hosted runner to 2.1.359**

The Claude Code 2.1.359 release of January 5, 2027 listed several changes that affect self-hosted runners. Work through them in this order.

1. **Find faulty settings files.** Run `claude doctor` and fix each file it lists. A breaking change in this version meant that a settings file with a mistake, a comment or a trailing comma can now have its deny, ask and `sandbox` rules applied, so it can block commands.

2. **Restart the runners after fixing.** A second breaking change covered self-hosted, `claude -p` and Agent SDK sessions: some mistakes in a settings file that turns on the sandbox now keep these sessions from starting. Correct the file first, then restart any runners.

3. **Check the `checkout` and `post-session` hooks.** The 2.1.359 notes recorded a breaking change in effect since 2.1.283: under Anthropic-managed git, `GIT_SSL_NO_VERIFY` isn't passed on to these two hooks. Set `GIT_SSL_CAINFO` for that git address.

4. **Choose how deletes are handled in auto mode.** Auto mode began deciding more delete commands that it previously refused, for example:

   ```
   ssh host "cd dir; rm -rf $DIR/*"
   ```

   To have self-hosted runners go on refusing these, add a deny rule for any one Bash command to the managed settings in effect there. `Bash(shutdown:*)` is enough. If your sessions receive server-managed settings, put the rule there; otherwise put it in the runner's `managed-settings.json`.